**Q: Are there tests in Claude Academy's "Building with the Claude API" course? How long is the first one, and do I get anything for finishing?**

Yes, the course includes 8 quizzes, and that count includes the Final Assessment at the end. The first is called "Quiz on accessing Claude with the API" and is listed at 6 minutes. It comes right after the Structured data lesson and just before the Prompt evaluation lesson. The other quizzes cover prompt evaluation, prompt engineering techniques, tool use with Claude, features of Claude, Model Context Protocol, and agents and workflows. The course also has a completion badge.